**Finding out how Claude Fable 5.1 treats a failed check**

To learn whether a request to Claude Fable 5.1 is rejected or accepted when its thinking is invalid, create the invalid thinking yourself. You need a conversation with a thinking block that Claude Fable 5.1 produced, and it must go back to that model. Include the beta header `thinking-binding-controls-2026-08-01`, and don't set `prefix_mismatch_behavior`, since a value would choose the outcome. The block has to fail the prefix check, which compares what precedes it now with what preceded it originally. Adding or rewording one field achieves that: `system`.